**Design note: a product selector for a Claude Enterprise analytics dashboard**

The dashboard has tabs for skills, plugins, artifacts and chat projects, all fed by the Claude Enterprise analytics endpoints. A single shared product dropdown will not work, so each tab defines its own options.

**Skills tab.** The beta endpoint `/v1/organizations/analytics/skills` returns `product` on a row only when the request includes `group_by[]=product`. Five values are possible, all canonical Cost & Usage names: `chat`, `claude_code`, `cowork`, `office_agent` and `chat_cowork_unified`. Selecting `office_agent` expands the row using `office_metrics`, which holds the breakdown by Office product.

**Plugins and artifacts tabs.** Plugin attribution exists on just three surfaces, so `/plugins` yields `cowork`, `claude_code` and `chat_cowork_unified`. `/artifacts` yields those three plus `chat`. Neither tab offers `office_agent`.

**Projects tab.** The dropdown is hidden. `/apps/chat/projects` lacks the product dimension and rejects `product` in either `group_by[]` or `filter[]`.

**Column units on the skills tab.** Headers must distinguish conversations from sessions:

| Object | Count field |
|---|---|
| `chat_metrics` | `distinct_conversation_skill_used_count` |
| `claude_code_metrics`, `cowork_metrics` | `distinct_session_skill_used_count` |
| `office_metrics.excel`, `.outlook`, `.powerpoint`, `.word` | `distinct_session_skill_used_count` |
| `chat_cowork_unified_metrics.chat` | `distinct_conversation_skill_used_count` |
| `chat_cowork_unified_metrics.sessions` | `distinct_session_skill_used_count` |

The last two rows cover use recorded while members had Chat and Cowork unified, which places Cowork's features inside claude.ai chat, turned on. The parser treats that object as optional, because responses omit it where the unified mode is not available. It also accepts null counts, which occur in date-range mode when a value cannot be computed.